The build for a food truck locator fails with an undefined `toolrunner`. Its developer pasted in a snippet that lets Claude call a Go function automatically, but the file imports only the main Anthropic package.

Code that uses the Anthropic Go SDK's tool runner, the beta feature that handles the tool use loop, needs two SDK imports:

```go
import (
    "github.com/anthropics/anthropic-sdk-go/v2"
    "github.com/anthropics/anthropic-sdk-go/v2/toolrunner"
)
```

The first path provides the package named `anthropic`, even though the path ends in `/v2`. Types such as `anthropic.BetaTool` and `anthropic.BetaToolRunnerParams` come from it. The second path provides `toolrunner`, home of `toolrunner.NewBetaToolFromJSONSchema`, which creates the tools that the runner executes. Both paths include the `/v2` segment. Standard library packages that the handlers use, such as `context` and `fmt`, are imported alongside these two.